# Worked Example: Marking a Claude System Prompt for a One-Hour Cache

An analyst's Python script asks `claude-opus-5-6` about a long report through the Claude API, with roughly twenty minutes between questions. The developer wants to choose exactly which block is marked for prompt caching and how long the entry lives.

**Picking the method.** A top-level `cache_control` argument caches the last cacheable block automatically. This developer wants fine-grained control, which is the case for manual caching, where `cache_control` is written on specific content blocks.

**Reshaping the system prompt.** To mark the system prompt by hand, pass `system` as a list of text blocks and add the marker to the block:

```python
import anthropic

client = anthropic.Anthropic()

response = client.messages.create(
    model="claude-opus-5-6",
    max_tokens=16000,
    system=[{
        "type": "text",
        "text": "You are an expert on this large document...",
        "cache_control": {"type": "ephemeral"}
    }],
    messages=[{"role": "user", "content": "Summarize the key points"}]
)
```

**Setting the lifetime.** No time-to-live (TTL) is given above, so the entry gets the default of 5 minutes. That is shorter than the analyst's twenty-minute gaps. One extra key raises the TTL to an hour:

```python
"cache_control": {"type": "ephemeral", "ttl": "1h"}
```

The `type` value is `"ephemeral"` in both versions, and only the `ttl` key differs.

**Confirming the result.** After a call, `response.usage.cache_creation_input_tokens` reports tokens written to the cache, and `response.usage.cache_read_input_tokens` reports tokens served from it.